Someone who wants a structured path through Claude Cowork, from first contact to a final knowledge check, can find one at academy.claude.com. The path begins with "Meet Claude Cowork", moves on to "Make Claude Cowork yours", continues with "Use Claude wherever you work", and then reaches "Sharing and safety in Claude Cowork". A last section, "Check your understanding", closes the sequence. The Claude Academy course built this way is called "Introduction to Claude Cowork".